**Q: First time calling Anthropic's admin endpoints. What does the simplest cost request look like, and which key goes in it?**

Here is a basic call to the Cost API of the legacy Usage and Cost API. It covers January 1 to January 31, 2025, grouped by workspace and description:

```bash
curl "https://api.anthropic.com/v1/organizations/cost_report?\
starting_at=2025-01-01T00:00:00Z&\
ending_at=2025-01-31T00:00:00Z&\
group_by[]=workspace_id&\
group_by[]=description" \
  -H "anthropic-version: 2026-10-21" \
  -H "x-api-key: $ANTHROPIC_ADMIN_KEY"
```

`starting_at` and `ending_at` set the period, and each `group_by[]` adds one dimension. `$ANTHROPIC_ADMIN_KEY` holds Admin API credentials, such as a Console Admin API key; a key scoped to a single workspace won't work. The endpoint serves Claude Console organizations and isn't available to Claude Enterprise organizations. A new integration should use the Usage and Cost Analytics API (beta).